**Can I run the Agent Proxy as root, or as my normal admin user? If not, how do I set up the right account on Ubuntu?**

Neither. Claude Code's self-hosted Agent Proxy (public beta) runs as a non-root account named `agent-proxy`. It must have no `sudo` and no group that gives root. Its primary group is also called `agent-proxy` and contains only that account, and its home folder has mode 700.

On Debian or Ubuntu, run these from your own login:

```bash
sudo useradd --system --user-group --create-home --home-dir /var/lib/agent-proxy --shell /usr/sbin/nologin agent-proxy
sudo chmod 700 /var/lib/agent-proxy
```

The first command creates the account with its own group and no login shell. The second closes the home folder to other accounts.